Kwame inherited a half-finished approval setup from a colleague. He finds a risk-rating definition at `.claude/classifiers/change_risk/def.yml`, reads it twice looking for a line that names it, and can't tell what to type in the rules to refer to it.

The name is in the path. In Claude Approvals, which Team and Enterprise organizations can use in public beta, a custom classifier is a question about a pull request that a Claude model answers, and it takes its name from its folder. Rules in the policy file, `.claude/approvals.yml`, write that folder name with the prefix `repo/`. The folder here is `change_risk`, so the name is `repo/change_risk`:

```yaml
if: "repo/change_risk = low"
```

When Kwame adds another classifier, he picks its name by naming a new folder under `.claude/classifiers/`, using lower-case letters, digits, and `_`. The classifiers that come with Claude Approvals are written differently, as `claude/code_review` and `claude/diff`.